To run several Claude agents concurrently from Python in typically less than thirty seconds, a developer needs the public Anthropic SDK, `asyncio` and any API key. The package comes from `pip install -qU anthropic`. With `ANTHROPIC_API_KEY` set in the environment, the client picks up the key without arguments:

```python
import asyncio
import anthropic

client = anthropic.AsyncAnthropic()  # reads ANTHROPIC_API_KEY from env
MODEL = "claude-opus-4-8"  # swap for the newest Claude model available to you
```

The model ID is a starting value that should be replaced when a newer Claude model is available. This is the setup of "Async multi-agent orchestration", which the Claude Cookbook published on June 8, 2026.